**Reading the product text out of a match**

Claude answers from readable product descriptions, so the search results have to supply the text itself. The Claude Cookbook's Python recipe "Retrieval-augmented generation using Pinecone" (February 18, 2024) saves each description next to its vector at upload time, under the key `description`. A later search returns that text in each match's `metadata` dictionary, where the code can collect it. The recipe's `index.query` calls are made with `include_metadata=True`.

```python
search_results = index.query(vector=query_embed.embeddings, top_k=3, include_metadata=True)
for search_result in search_results.matches:
    results_list.append(search_result["metadata"]["description"])
```